`ReviewExpiryDays` governs every object whose name starts with `review-` in an Enterprise Frontier Safeguards (EFS) S3 bucket, counting from when the object is written or replaced. The default is 2555 days, about 7 years, and the range is 1 to 9999. A summary expires after `TranscriptsExpiryDays` if that is shorter. Files expire even when a review is unfinished, so set at least 8 days more than the time to respond to a case. A new number also covers existing files: lowering it can expire older files and remove earlier versions.